Retention at Pluto, the company in Claude Academy's Claude Enterprise example, is set organization-wide to the shorter window that the regulated Payments & Trust function requires. That function is the reason the whole organization runs on the shorter window. Alongside the retention setting, Pluto has the Compliance API on and a named reader in the security review. Retention is also one of the four hard-to-undo settings in a rollout.